`claude-haiku-5-5` is the single Haiku model that can carry on while a slow tool call stays open on the Messages API. Sonnet contributes `claude-sonnet-5`, `claude-sonnet-5-5` and `claude-sonnet-5-6`; Mythos, `claude-mythos-5`, `claude-mythos-5-1` and `claude-mythos-5-2`; Fable, `claude-fable-5`, `claude-fable-5-1` and `claude-fable-5-2`; and Opus, `claude-opus-4-8`, `claude-opus-5`, `claude-opus-5-5` and `claude-opus-5-6`. Not every platform carries all of them: Claude Platform on AWS, for example, has no Mythos model for this. Together they are the supported models for async tools, a stable feature.